**Some of my Claude API requests use only the Excel Skill and others add PowerPoint. My prompt cache keeps missing. Are those related?**

Yes. Prompt caching depends on a matching prefix across requests, and Agent Skills are part of that prefix: the Skills you list in the Messages API `container` parameter render into the system prompt in a fixed order. Send an identical list and you get the same cacheable prefix, which is a cache hit. Change the list and the cache breaks.

These two Python values produce different prefixes, so going from the first to the second misses:

```python
first = {"skills": [{"type": "anthropic", "skill_id": "xlsx", "version": "latest"}]}

second = {
    "skills": [
        {"type": "anthropic", "skill_id": "xlsx", "version": "latest"},
        {"type": "anthropic", "skill_id": "pptx", "version": "latest"},
    ]
}
```

For the best caching performance, send the same Skills in the same order on each request.